The null `claude_tag_user_id` row, in the Claude Enterprise Analytics API's beta cost endpoint grouped by that value, collects Claude Tag spend with no attributable person. Examples are the channel session's own work, which is `monitoring` spend; work that Claude started on its own in a thread started by Claude, another app or a bot, which is `proactive` spend; and a routine whose creator can't be identified. Because of this row, per-user rows can sum to less than the Claude Tag total.